**`generateToolpath` and `clearToolpath` in Fusion**

`generateToolpath` starts toolpath generation in Fusion, but the future it returns is unreliable, according to the CAD adapter reference in the Claude for Manufacturing plugin. Scripts poll `op.isGenerating` and `op.hasToolpath` instead of waiting on its return. `clearToolpath` has to be called before regenerating, because editing a parameter does not invalidate an existing toolpath, and without the clear the old path is read as new.